A developer on Claude Managed Agents (beta) finds that a session update adding a Model Context Protocol (MCP) server does not go through. Starting a new session for an agent with MCP servers is refused as well, and so is validation of an MCP OAuth credential held in a vault (a stored collection of credentials). A single cause accounts for all three: an organization admin has turned off the MCP connector, a Claude Console setting that Amazon Bedrock lacks.